**Q: I'd assumed that when an agent proxy rule allows a request, it always goes to the host named in the request. A colleague says rules can send it somewhere else. Who's right, and would the activity log show it?**

Your colleague is right. An agent proxy rule decides what happens to a session's matching outbound requests, and it can send allowed requests to a configured destination instead of the host they name. The Claude Compliance API shows this on the `ccr_agent_proxy_rule_created` activity returned by `GET /v1/compliance/activities`: `route_to_destination_id` holds the destination's ID, such as `"apd_01HX..."`.

The field is optional and nullable. It is unset when the rule reroutes nothing, so a value there is your sign that allowed traffic goes to that destination rather than to the named host.